A construction estimating assistant has a materials price tool that runs in the contractor's own backend. During a long estimate, Claude's response pauses with a finished tool call among its blocks and a `container` in the reply. The developer's instinct is to run the tool and attach the answer.

Resumable Messages (beta on the Claude API, header `resumption-2026-10-08`) continue a paused turn when the client returns its resumption token, and two rules cover tools. A complete `tool_use` block from the paused response goes back in the turn's `assistant` message with no `tool_result`. And if a response of the turn returned a `container`, the resuming request sends the container ID together with `resumption.token`. An application that resumes later should store the latest container ID with the last token. These rules apply while `stop_details.resumption` has the type `available`. At a `tool_use` stop, `stop_details` has no `resumption` field.